**Question:** Claude Desktop on third-party (3P) removes old SSH and WSL sessions for us, but Claude Code's transcripts keep piling up on the hosts. How do I expire those?

**Answer:** Those transcripts belong to Claude Code, which keeps them at any age by default, so the limit goes in Claude Code's settings. You have two options: `cleanupPeriodDays` in Claude Code managed settings, or `desktopSessionCleanupPeriodDays` in Claude Code's user or managed settings. Set it on each SSH host and in each WSL distribution. Take care with the managed route. New managed settings can replace the policy that Claude Desktop supplies, including the sandbox, so follow the procedure for adding a key to Claude Code managed settings.